**I assumed `example.com` in a Managed Agents environment's `allowed_hosts` covers `www.example.com`, like it does on the web tools. Doesn't it?**

It doesn't. Claude Managed Agents (beta) matches the two lists by different rules:

| List | Entry | Covers | Excludes |
| --- | --- | --- | --- |
| Environment `allowed_hosts` | `example.com` | That host only | `www.example.com` |
| Environment `allowed_hosts` | `*.example.com` | All subdomains | `example.com` |
| Web tool `allowed_domains` | `example.com` | The domain and all subdomains | Other domains |

An agent that needs a site plus all its subdomains requires both `example.com` and `*.example.com` in `allowed_hosts`. In any other case, list the exact hosts.